**Who is the actor? A guide to five Compliance API activity types**

For some activity types returned by GET `/v1/compliance/activities`, more than one person is involved, and the actor on the record is only one of them. Pick the question that you need answered.

**Who supplied a Claude Code agent proxy credential that now takes traffic?** A provisioning link lets a teammate submit a credential for an owner to approve. `ccr_agent_proxy_provisioning_link_enabled` names the organization owner who switched the credential's disabled rule to enforce. The submitter is the actor on the prior `ccr_agent_proxy_provisioning_link_submitted` event, so read that one.

**Who supplied a credential that was turned down?** One record is enough. `ccr_agent_proxy_provisioning_credential_rejected` has the owner as actor and records the submitter for attribution. Rejection deletes the credential and its disabled rule and revokes the link. Do not confuse it with `ccr_agent_proxy_provisioning_link_revoked`, which covers an owner revoking a link that was still unfilled.

**Who copied an artifact?** On `claude_artifact_duplicated`, the actor is the user who copied an artifact they could view into a new one that they own. The original is not modified. Creation and failed access have their own types, `claude_artifact_created` and `claude_artifact_access_failed`.

**Who commented?** `claude_artifact_commented` names the user who added a comment, changed a thread's resolved state or deleted a thread on a published artifact. The comment text stays with the artifact, outside the record. Views of comments appear as `claude_artifact_comments_viewed`.

**Who ended a connector (MCP server) share on an artifact?** `claude_artifact_connector_share_revoked` names whoever revoked it, or the system when the sharing member was found to have view access only. Some shares stop working without any such record, for example after an administrator turns Live sharing off.